**How does the day-by-day trip view get built in the travel demo of anthropics/commerce-agents? I'm curious where each day's contents come from.**

The file `api/itinerary.py` in the ACME Travel example registers `present_itinerary`, the presentation extension that lays a trip out by day. Each day is filled from products that the session has already seen in the catalog of stays, flights and experiences. The night structure of the trip is recorded separately, through `note_trip_plan`. Planned nights matter later on: when a stay is first added with `add_to_cart`, the storefront backend `MockTravel` books the nights that the itinerary planned.